# One operation, three front doors: updating a telemetry destination

A telemetry destination in the Claude API is an organization's OpenTelemetry export target: an OTLP/HTTP endpoint, the request headers sent with each delivery, the content of the exported spans, and the workspaces it covers. The beta operation Update a Telemetry Destination, `POST /v1/organizations/telemetry_destinations/{destination_id}`, changes a destination's settings, its state, or its workspace scope. The destination ID has the form `tdst_...`.

The operation is reachable in three places: directly at `api.anthropic.com`, through Claude Platform on AWS, and through Google Cloud (Anthropic managed). Each place has its own base URL and its own way of authenticating.

The addresses differ in where they put platform information:

- **Direct Claude API:** `https://api.anthropic.com/v1/organizations/telemetry_destinations/$DESTINATION_ID`
- **Claude Platform on AWS:** `https://aws-external-anthropic.$AWS_REGION.api.aws/v1/organizations/telemetry_destinations/$DESTINATION_ID`. The AWS region sits inside the hostname, and the path matches the direct API's path.
- **Google Cloud (Anthropic managed):** `https://claude.googleapis.com/v1/projects/$ANTHROPIC_GOOGLE_CLOUD_PROJECT/locations/global/claudeOrganization/invoke/v1/organizations/telemetry_destinations/$DESTINATION_ID`. The hostname is fixed. The Google Cloud project goes into the path, and the ordinary API path follows `/locations/global/claudeOrganization/invoke`.

Credentials differ as well. The direct call sends an Anthropic API key as a Bearer token, the AWS call is signed with AWS SigV4, and the Google Cloud call sends a Google access token.

The payload format is common to all three. The curl examples for the direct API, AWS and Google Cloud each send a JSON body together with `Content-Type: application/json` and `anthropic-version: 2026-10-21`. That body must contain at least one field. Omitted fields keep their stored values, with one exception: changing the endpoint's hostname or port removes the destination's registered headers.